A Claude Code hook that relies on a model to evaluate an event has two things to settle: what text the model receives, and which model does the evaluating. The text is mandatory and goes in `prompt`. Choosing a model is optional and is done with `model`; without it, evaluation runs on whichever model Claude Code uses for background functionality. These two settings belong to prompt hooks and agent hooks, which take them in addition to the common hook fields.